Yusuf's document-cleanup agent shows its "finished" banner too early. He prints it on the first `message_stop` event, and then a tool runs and more text streams in underneath.

In the Claude Agent SDK, `message_stop` closes a single message, and further streaming events can follow after a tool executes. The signal that the agent has finished all work is the result message. In Python it's `ResultMessage`, imported from `claude_agent_sdk` and checked alongside the stream event branch of the `query()` loop:

```python
from claude_agent_sdk import query, ClaudeAgentOptions, ResultMessage
from claude_agent_sdk.types import StreamEvent

options = ClaudeAgentOptions(include_partial_messages=True)

async def run():
    async for message in query(prompt="Find all TODO comments in the codebase", options=options):
        if isinstance(message, StreamEvent):
            event = message.event  # render text and tool status
        elif isinstance(message, ResultMessage):
            print("\n\n--- Complete ---")
```

TypeScript code makes the same check with `message.type === "result"`, next to the `message.type === "stream_event"` branch.